**Reading every page of a skills list**

To collect all skills from the Claude API, repeat the request to `GET /v1/skills` (List Skills, beta) until the results run out. Each response includes a token for the following page in its `next_page` field. Send that token back as the `page` query parameter, which expects this string and not a page number. The loop ends when a response has `"next_page": null`. Below, `TOKEN` is a shell variable set to the last `next_page` value received:

```bash
curl "https://api.anthropic.com/v1/skills?limit=100&page=$TOKEN" \
    -H 'anthropic-version: 2026-10-21' \
    -H "Authorization: Bearer $ANTHROPIC_API_KEY"
```